Sizwe Kapoor, a technical marketer at an agency, likes to know what a plugin exposes before adding it. He is checking which tools relate to pulling data, running actions and connecting ad accounts.

The Claude marketplace listing for Windsor.ai for Paid Media names its tools. Among them are two with "action" in their names, `list_actions` and `execute_action`, and three for data and fields, `get_data`, `get_fields` and `get_options`. Three mention connectors: `get_connectors`, `get_connector_authorization_url` and `get_connector_connect_info`. Two concern custom fields, `get_custom_fields` and `create_custom_field`, and there is also `upload_files`. The listing gives these tool names without describing each one's parameters. Sizwe can read them alongside the plugin's stated scope: creating, managing and reporting on campaigns in Google Ads, Meta Ads, TikTok Ads, LinkedIn Ads, Microsoft Ads and Amazon Ads.